**Taking a tool away late in a session**

Once a deployment step finishes, an agent on Claude Opus 5.6 should no longer have its deploy tool. Deleting the definition from the request's top-level tools would force a full rebuild of the Claude API prompt cache, since tools sit at the start of the rendered prompt. A `tool_removal` block withdraws the tool with the cache intact, and `tool_addition` does the reverse. Send `mid-conversation-tool-changes-2026-07-01` or `inline-tools-2026-09-15` as a beta header to use them. The same agent on Claude Sonnet 5 would not have this option.